In a busy Slack channel, a support lead named Grace sees Claude's reply end partway through and cannot tell who halted it or how to resume. She also wants to see only the scheduled tasks belonging to this one thread.

The Claude Code 2.1.281 changelog lists two Claude Tag changes that help her. After someone presses Stop, a short line now appears in the Slack thread naming who stopped Claude's response and saying to mention @Claude to continue. Grace reads the name and mentions @Claude to pick up again.

The second change concerns routines, which are scheduled tasks. When asked for the routine list in a Slack thread, Claude now shows that thread's own scheduled tasks by default instead of every routine in the channel.